**Prices tied to your release**

The list prices that Anthropic had as of your release are what a self-hosted Claude Managed Agents server uses unless you replace them. That default doesn't cover every case. An operator who wants running time counted, or who runs agents under a model ID of their own, needs to set their own prices on the server. These prices matter because they're the ones that session budgets use.